Priyanka holds the Owner role in her architecture firm's Claude organization. She has decided which tools and instructions Claude should have for reviewing project bids, and she has been searching for the place to group them and switch them on for `#bids`.

The place is Claude Tag's admin settings at `claude.ai/admin-settings/claude-tag`. A grouping like hers is a bundle: a named set of connectors, repositories, allowed domains, plugins and instructions for one kind of work.

She opens **Claude's access**, selects the **Bundles** tab and creates the bundle. Then she adds the places where it applies, which can be all of Slack, a workspace or a channel. For bid reviews she adds the `#bids` channel. A Claude Tag admin, a member whose custom role includes the **Claude Tag Admin** permission on the Enterprise plan, could do the same steps.